**The gate in Claude Code's `telemetry` mod**

The gate is the hook in Claude Code's `telemetry` mod that sits above the `telemetry.log` and `telemetry.mark` hooks and decides whose analytics are served. It serves plugins built into Claude Code and installed plugins that the host holds as official, such as those from an official marketplace. A row or a mark from any other plugin, whether a person installed it or an administrator listed it, is refused with a reason. To decide, the gate reads three fields, `tier`, `isOfficial` and `pluginId`, from `next.origin`, the stamp the host puts on every call to name the plugin that raised it.